An accountant likes approving each step when she hands Claude an unfamiliar job. For a long, routine task during a week of back-to-back meetings, though, she cannot keep stopping to answer.

The unified Claude app, which merged Claude Cowork and chat starting September 16, 2026, lets her choose how Claude checks in. By default, Claude asks before taking an action, so if she changes nothing she keeps getting asked first. The alternative is something she has to turn on: Claude keeps working and checks in only when something needs a closer look. That option fits her meeting-heavy week, while the default fits work she wants to watch closely. Anthropic's description of the choice ends with the statement "You keep the final say."